**I'm new to managing AI tooling budgets. Is there a way to limit how much our people spend on Claude Code if we go through the Claude apps gateway?**

There is, through a feature Anthropic calls spend caps. The Claude apps gateway lets you set spend limits over three time windows: daily, weekly, and monthly. You can apply a limit at three levels as well: the organization, a group, or an individual user. A company could, for instance, set a monthly limit for the whole organization and a daily limit for a particular user. The gateway also provides per-user cost attribution for Claude Code, so spend can be traced to each developer.